**Q: I work at a software company with an MCP server, and a friend works on an identity product. How would either of us get to support Claude's enterprise-managed auth?**

The route is the same for both of you. Anthropic says any identity provider or MCP provider can add support for enterprise-managed auth by implementing the open extension to the MCP authorization spec. MCP is the Model Context Protocol, and the extension is named Enterprise-Managed Authorization. Claude's enterprise-managed auth is the first implementation of it. At the June 18, 2026 launch, Anthropic also invited providers to submit interest to join the beta.